**Invoice shows cache writes costing more than regular input. Billing bug?**

*I turned on prompt caching with Claude Opus 5.6 to save money, and the tokens written to cache came out pricier than plain input tokens.*

That's expected. Claude prompt caching charges a premium when a prompt prefix is stored, and the premium depends on the TTL (time to live, how long the entry lasts). A write with a 5-minute TTL costs 1.25 times the model's base input token price. A write with a 1-hour TTL costs 2 times that price.

Claude Opus 5.6 has a base input price of $4 per million tokens, so 5-minute writes are $5 and 1-hour writes are $8. Later requests that reuse the prefix pay the cache read price, which is $0.20 per million tokens on that model.